FlyBest Hotels — AI Travel Booking, a plugin in the Claude marketplace, compares two kinds of live rates at luxury hotels, according to its listing: public rates and travel advisor rates. The listing says the comparison comes with totals and cancellation terms. It also includes what the listing calls Advisor Exclusive Benefits, a label for extras such as breakfast for two or a hotel credit.